Why might a subagent that nobody listed show up in a Claude Managed Agents multiagent session (beta), using the coordinator's model and its full tool set? By default, a coordinator (the delegating agent) of type `multiagent_20261001` is not confined to `subagents.predefined_agents`; it may also define agents on its own and delegate to them. Those agents take the coordinator's model together with all its tools. The switch responsible is `subagents.inline_agents`, which stays on until it is set to `{"type": "disabled"}`.